Aisha leads a small engineering team and wants her plugin to include a dedicated reviewer that can read and search files but uses no other tools.

In the create-cowork-plugin component schemas of Anthropic's anthropics/knowledge-work-plugins repository, this component is an agent. It lives at `agents/agent-name.md` and is written as Markdown with YAML frontmatter. Four fields are required: `name`, `description`, `model` and `color`. The `description` states the triggering conditions and contains `<example>` blocks. A fifth field, `tools`, is optional; it is an array that restricts the agent to specific tools. The sample `code-reviewer` agent ends its frontmatter like this:

```markdown
model: inherit
color: blue
tools: ["Read", "Grep", "Glob"]
---
```

Aisha creates `agents/code-reviewer.md`, fills in the name and a description with examples, and keeps the `tools` line so the agent is limited to those three tools.